**Q: My understanding is that Anthropic's finance agent templates can be used as plugins and can also be run from code. Is that correct, and which plans get them?**

That is correct. According to Anthropic's announcement of May 5, 2026, each of the ten financial services agent templates comes in two forms. The first is a plugin for Claude Cowork and Claude Code, available on all paid plans. The second is a cookbook for Claude Managed Agents, meant for firms that want to run the agent programmatically. An agent such as Month-end closer or KYC screener can therefore be used as a plugin in Claude Cowork or Claude Code, or run programmatically by way of its Claude Managed Agents cookbook.